**A long pause after the opening query**

A wait of as much as 30 seconds after the first question does not mean that a chat session has hung. Three things account for it: server initialization, Claude working on the query, and tool execution. The right reaction is to leave the program running rather than stopping it, since later answers usually arrive sooner. This is the expected first-response timing of the TypeScript client from the Model Context Protocol (MCP) "Build an MCP client" tutorial.